**Q: I cloned the claude-agent-sdk-demos repo to try the email agent, and `PROFILE.MD` under `email-agent/agent/data/` is basically blank. Did my clone break, or am I supposed to write it by hand?**

Your clone is fine. In the email-agent demo of the `anthropics/claude-agent-sdk-demos` repository, `email-agent/agent/data/PROFILE.MD` is a personal profile that ships with only this heading:

```markdown
# Personal Profile - Ask the agent to fill this out
```

No fields, sample values or other text follow it. The heading doubles as the instruction: the intended way to populate the profile is to ask the demo's agent to fill it out for you, rather than expecting it to arrive already completed.